Claude Security, Anthropic's vulnerability scanner released in public beta for Claude Enterprise customers, needs no API integration and no custom agent build. An admin enables it in the admin console. Users then reach it from the Claude.ai sidebar or at claude.ai/security, select one of their repositories, and start a scan. A scan can also be scoped to a specific directory or branch.